**Can our gateway tell people why they got cut off?**

*We route Claude Desktop through our own LLM gateway, and it enforces a monthly budget per person. Right now people just file tickets when things stop working. Is there any way to put our own explanation in front of them?*

Yes. If your LLM gateway enforces a budget or spend limit, you can have Claude Desktop display your gateway's own message to a user who reaches it. The gateway does this by answering the blocked request with HTTP `402` and putting your text in the error body.

You also have two options before anyone is blocked. You can show users their limits in Claude Desktop, or you can warn them in your own words as they approach the limit.